`<example 5>` in Anthropic's Acme Insurance support prompt for the Claude API models collecting a tool's inputs before the tool is used. The customer asks for a quote. The sample assistant asks for the details below, then says it will use the quoting tool once they are provided. The questions match the required inputs of `get_quote`, the tool that calculates a monthly premium: `make`, `model`, `year`, `mileage` and `driver_age`.

```text
1. What is the make and model of your vehicle?
2. What year was it manufactured?
3. Approximately how many miles have you driven?
4. What is the age of the primary driver?
```